# Which connection string goes into the dump command

Halfway through an upgrade, the developer of a museum audio-guide generator stares at the placeholder in the backup command and wonders what to paste. The product runs on self-hosted Claude Managed Agents on Kubernetes, and the command begins `PGSSLMODE=require pg_dump -d '<connection-string>' -Fc`.

The value lives in the server values file, `cma-server-values.yaml`. The first place to look is `migrate.database.url`. Only when that setting is absent does `database.url` supply the string.

Two edits come before pasting it:

1. Remove any password. The command prompts for it, and the default install keeps it in the `cma-server-db` Secret.
2. Change any certificate path so that it points at a copy of the certificate on the machine running the backup.

The museum's string names a certificate, so the developer copies that file to the workstation and updates the path to match.